**Escape in a side pane (Claude Desktop, third-party deployments)**

The Escape key gained a new job in third-party (3P) deployments with Claude Desktop v4.4212.0 (2026-10-29). When focus is in a side pane of a chat or Cowork task, such as a file or connector pane, Escape closes the pane and returns focus to whatever opened it. While Claude is replying, the first Escape in a pane closes the pane, and a second Escape stops the reply.